**Q: An API key in my Claude Desktop Code tab transcript is hidden. Did something corrupt the output? How do I see the real value?**

Nothing is corrupted, because the masking is intentional. Claude Desktop v1.17377.1, released on 2026-06-30, updated the Code tab's transcript to mask API keys and tokens by default. To see the value, click the eye icon, which reveals it. If you remember keys and tokens showing in the clear, that fits an earlier version: masked display became the default in v1.17377.1, and revealing a key or token took a click on the eye icon from then on.